**Q: I'm new to the Automation Anywhere Code plugin. Besides building automations, does it come with anything to help me get set up, or anything that helps it get better over time?**

A: It does. The plugin's listing in the Claude marketplace says it includes three such things: guided onboarding, a build playbook, and a self-improving learnings log. The onboarding is a setup done once per machine that connects the plugin's "build" skill to a real Automation Anywhere Control Room tenant. On the learning side, the plugin has an "improve" skill that reviews, records and shares what it has learned from your real work, such as the errors it hit and their true causes.